**Q: Right after I create a Skill on the Claude API, is `latest_version_id` going to be null until I publish a version? And what does it point to?**

It won't be null. In the Claude API, a Skill holds at least one version, so `latest_version_id` on the Skill object is always set, including in the response to `POST /v1/skills` when the Skill has just been created. The field is a string holding the ID of the newest Skill Version. That is also the version that `latest` references resolve to, so reading `latest_version_id` tells you which Skill Version a `latest` reference means. Your code doesn't need a branch for a Skill with no version.